An agent built on the Claude API that searches on every request will earn a perfect score if its eval holds only cases where searching is correct. Optimising against such a one-sided eval produces one-sided optimisation, and the same trap exists for evals of refusing, calling tools and escalating. The fix is to add cases where the right choice is to hold back from the action. The eval health checklist for Claude Platform calls this both-directions coverage.